**iOS Simulator pane: minimum Claude Desktop version**

The iOS Simulator pane, a public beta in Claude Code Desktop on macOS, needs Claude Desktop v1.24012.0 or later. If the pane doesn't open when Claude runs your app, update by opening **Claude > Check for Updates…** and restart the app afterward. Some device types need newer releases: an iPhone Duo requires v4.29.0 or later, and Apple TV or Apple Vision Pro simulators require v18.35363.0 or later.